**The structure of a multi-block message from Claude**

A text-only response from the Claude Messages API holds a single text block. Tool use, the feature that lets Claude ask an application to run one of its functions, introduces a different response shape. When Claude decides to use a tool, the assistant message carries several blocks in its `content` list, combining text with tool usage information. These blocks also go by the name "parts", so the two terms refer to the same items in the list.

Two kinds of block typically appear, and each has a different audience.

The **text block** is meant for people. It is human-readable text in which Claude explains what it is doing, for instance: "I can help you find out the current time. Let me find that information for you".

The **ToolUse block** is meant for the developer's code. It specifies the tool to call and the parameters to use, and it includes four pieces of information:

| Piece | Purpose |
|---|---|
| ID | Tracks the tool call |
| Name | Identifies the function to call, such as `get_current_datetime` |
| Input parameters | Supply the values for the call, formatted according to the JSON schema that the developer wrote for the function |
| Type | Designates the block as `"tool_use"` |

The pairing of one text block with one ToolUse block is the typical case for such a message. Code originally written for text-only conversations treats a response as one piece of text, whereas code for tool-enabled conversations has to treat `content` as a list whose entries can be of different types.